A long test run or a subagent doesn't have to be killed just so Claude reads your queued messages. In Claude Code v2.1.281 and later, work that can move to the background is shifted there and continues, while Claude picks up your messages within the current turn. You get this by pressing `Ctrl+Enter`. The same key interrupts the turn in three cases: a `!` shell command sits ahead of your messages in the queue, Claude is just writing a reply, or the running work can't be backgrounded. The key arrived in v2.1.275, and until v2.1.281 it interrupted even backgroundable work.